**Project knowledge in Claude**

Project knowledge is the set of documents uploaded to the knowledge base of a Claude project, which is a self-contained workspace for a specific stream of work. Claude references these documents across all chats within that project, so a file uploaded once does not have to be uploaded again for each new conversation. Every conversation started inside the project automatically has access to the knowledge base, and it also follows the project instructions, the directions that tell Claude how to behave there.